The person who completed an organization's setup is usually the one Anthropic emails about a failed bucket check on Claude Platform on AWS and on Claude Models on Google Cloud (Anthropic managed). Otherwise, the message usually reaches members able to manage encryption keys. Buckets that were used by a workspace earlier and now show **Draining** are covered too. These notices concern customer-owned storage, the customer's own bucket in the Enterprise Frontier Safeguards beta.